The existing Claude for Teachers skills received improvements from Anthropic for back-to-school in August 2026. Anthropic made accessibility upgrades to student-facing materials. It also incorporated a lesson preparation step into the lesson planning skill. These changes were announced on August 28, 2026, together with two new teaching skills, Lesson preparation and Check for understanding.